# Prompt Review: A Support-Desk Agent Targeting Claude Opus 5

These review notes cover a patch proposed by `/claude-api prompt-audit`, the command from the Claude API skill in Claude Code. The project is a support-desk agent whose target model is Claude Opus 5.

**The hunk under review**

```text
-After any refund or escalation, verify twice before submitting: re-fetch
-the order, re-check every figure in your reply against the fresh lookup,
-and review the reply a second time for errors.
+Before submitting a refund or an escalation, re-fetch the order and confirm
+every figure in your reply matches the fresh lookup.
```

**Comment 1: approve the hunk.** The fresh order lookup and the figure check survive, and the second pass goes. This is a cost fix. In Anthropic's support-desk evaluation, dropping "verify twice" reduced what Claude Opus 5 spent per ticket, and dropping "be maximally thorough" saved almost the same.

**Comment 2: treat the code finding as blocking.** The audit flagged `budget_tokens` at `support_agent.py:10`, which returns a 400 on Claude Opus 5. The code cannot run against its own target model until that is addressed.

**Comment 3: some findings concern accuracy.** The audit also reported contradictory rules and a `<scratchpad>` with "reason step by step," something now handled by a request parameter. In the same evaluation, removing contradictory rules restored accuracy on Claude Opus 5. So did removing a hand-rolled scratchpad that conflicted with the model's own thinking, and so did removing a retired thinking setting.

**Comment 4: check the untouched list.** The command states what it deliberately kept, here the refund window, the tone requirement, and the quality bar. Review is limited to a patch, with no full rewrite to reread.